Getting the signing check to pass on a first pull request to anthropics/claude-for-legal takes a single reply: `I have read the CLA Document and I hereby sign the CLA`. The reply answers a bot's comment, which links to the repository's `CLA.md` file and asks the contributor to confirm. The step does not repeat on later pull requests, because Claude for Legal's contributing notes say it is needed only once. The bot that posts the comment is CLA Assistant.